**What a `session.error` event can mean right after changing models**

`session.error` is an event that sessions in Claude Managed Agents (beta) report when they call a model whose data retention requirement the workspace doesn't meet. The agent update that selected the model can succeed in that situation, so an accepted update is no proof that the model is usable. Before changing an agent's `model` field, confirm three things about the workspace: it can use the new model, its rate limits for that model are high enough, and it meets any data retention requirement.